`expires_at` appears for each Developer API key in two Admin API operations on Claude Platform: List API Keys and Retrieve API Key. The Admin API serves organization management, and this value tells you when a key expires so that you can rotate it first. Rotating in time matters because an expired key returns a 401 `authentication_error` and can't be turned back on. The API keys table in the Claude Console displays the same expiration for every key.